# Confidence filtering in de novo binder design

The binder-gauntlet skill in the anthropics/life-sciences GitHub repository helps design and check de novo miniprotein binders. Its file `references/thresholds.md` collects the literature's pass marks, and the central one comes from re-predicting a designed complex with AlphaFold2 (AF2).

AF2 reports a predicted aligned error across the interface, called interface pAE or "pAE_interaction". Bennett et al. (Nat Commun 2023) ran AF2 with a target template plus an initial guess and reported "sharp increases in success rates for designs with pAE_interaction < 10". That mark is calibrated for AF2 with initial guess, and PAE values from other predictors have not been calibrated this way.

Applied retrospectively, Bennett found, AF2 filtering would have raised success nearly 10-fold. Two prospective AF2-filtered libraries had 8- and 30-fold higher success than libraries filtered on physics. The Rosetta ddG score "remains an effective filter", but it discriminated worse than AF2 pAE.

The RFdiffusion paper (Watson et al., Nature 2023) built the mark into a three-part definition of in-silico success: monomer pLDDT (the predictor's confidence score) > 80, interaction pAE < 10, and monomer RMSD (root-mean-square deviation) to the design model < 1 Å. Watson attributes one of RFdiffusion's two orders of magnitude to AF2-type confidence filtering.

Molecular dynamics has a smaller role in the file. Its authors write that they know of no published evidence that molecular dynamics improves hit rate beyond these filters, so the file limits it to a red-flag screen.